**The `anthropic-beta` header and setup 401s**

`anthropic-beta` is the header to check first when setup for a Claude Enterprise MCP tunnel returns 401. If a forward proxy removes it, configure the proxy to pass it through. If no proxy is removing it, run setup with a new token. In that case the setup token is either no longer valid or is a different credential, such as a connect token or a Developer API key. The message `it has no credential` is also fixed by running setup with a new token.